**Q: I'm new to Anthropic's financial-services repo and want to try the charting step of the initiating-coverage skill. What do I need to have ready, and how many charts depend on each piece?**

You need four inputs before Task 4 (Chart Generation) of the initiating-coverage skill can run. The skill is part of the equity-research plugin in anthropics/financial-services.

- The company research document from Task 1 supplies 9 charts.
- The financial model from Task 2, with all 6 tabs, supplies 8 charts.
- The valuation tabs that Task 3 adds to that model supply 6 charts.
- Access to external market data supplies 2 charts.

Together these four inputs account for the 25 required charts. Three of them are outputs of earlier tasks in the same skill, and the market data comes from outside it.